PR Steward, the Claude agent that pushes fixes to pull requests, works with repositories on github.com or on a connected GitHub Enterprise Server instance on port 443. It requires a Claude organization on a Team or Enterprise plan, where it is in public beta. PR Steward isn't available to organizations that have Zero Data Retention enabled, the HIPAA configuration applied, or customer-managed encryption keys.